"Pricing" is the Claude Platform reference for what Claude models cost. It contains the complete list of prices, and that list extends to batch discounts and to prompt caching rates. Because the price of a cache read differs from one model to another, no single figure covers every model. The page is located at https://platform.claude.com/docs/en/about-claude/pricing.